The developer of a live sales-coaching app on the Claude API has tried prompt trimming, a tighter output shape and Fast mode, which gives faster output at a higher cost. He wants to show the founder only the quickest configuration. The founder would then have no way to see how much speed came without paying more.

Whenever a lever that costs money has been measured, two results belong side by side. One is the best configuration at no more than today's cost. The other is the best within the cost limit that the founder set. The first shows what the changes give with no money added, and the gap between the two is what the extra dollars buy.

If one configuration turns out to be both, he says so. He recommends one of the two, notes what would change that choice, and leaves the decision to the founder.